Prospecting, lead enrichment and loading outreach sequences with Apollo.io can be done from inside Claude Code or Cowork through one MIT-licensed plugin. Two companies are credited for its parts: Apollo.io for the Apollo MCP Server that powers it, and Anthropic for the plugin specification. This is the Apollo plugin, which appears in the partner-built folder of the GitHub repository anthropics/knowledge-work-plugins.